**Letting members build slide decks and designs in Claude for Government**

An organization that wants its members to produce slide decks or designs with Claude has to enable the capability on the Config page, since it starts out disabled. Claude for Government introduced it as a beta in release 2026.11.17.1, split across a pair of settings. Their names are **Slides in Claude Desktop** and **Design in Claude Desktop**.